Each morning, a developer supporting a warehouse-inventory chatbot logs in to the Claude Console just to look at the state of one Amazon S3 bucket. He would like a script to print it instead.

The bucket is customer-owned storage for Enterprise Frontier Safeguards (EFS, in beta), and the Admin API can return it by storage ID. With the Python SDK, authenticated with the credentials used for customer-owned storage setup:

```python
client = anthropic.Anthropic()

storage = client.beta.organization.external_storage.retrieve(
    "estrg_01SDCCSbTxrXDpWc1phhtcfK"
)

print(f"status: {storage.status.type}")
```

The argument to `retrieve` is the ID of the storage, so he swaps in his own bucket's ID. The method lives under `client.beta.organization.external_storage`. The value of `storage.status.type` shows where the bucket stands in its lifecycle, for example `active` when at least one workspace is set to use it.